A pharmacology researcher spends her mornings in Claude drafting project notes, and she wants Claude to work with a well-known body of evidence on which genes and proteins might make good drug targets, instead of copying results across by hand.

The Claude marketplace lists a connector for this called Open Targets, described there as a "Drug target discovery and prioritisation platform." The connector is an MCP, and its listing says it provides a purpose-built interface and instructions to access and interpret the data and analyses in the Open Targets Platform. Both halves matter to her: the interface reaches the data, and the instructions concern how to interpret it. To set it up, she opens the Open Targets page at claude.com/marketplace/plugins/open-targets-connector and selects "Add to Claude", which opens in a new tab.